A film crew's production coordinator often invites more people than the calendar backend accepts. The developer of her scheduling assistant wants to know what she would read when a booking is refused.

Anthropic's calendar-agent tutorial for the Claude API shows this case in Python on `claude-opus-5-6`. The user asks for a one-hour all-hands with 15 invitees, and the tool raises `ValueError("Too many attendees (max 10)")`. The hand-written loop catches it and returns the text in a `tool_result` block with `"is_error": True`, the flag for a failed tool call. The expected reply states the limit and offers two ways forward:

```text
I tried to schedule the all-hands but the calendar only allows 10 attendees per event. I can split this into two sessions, or you can let me know which 10 people to prioritize.
```

The number 10 in that reply matches the limit named in the tool's error text.